A shift supervisor uploads the plant's shift calendar and worries that an outdated entry will quietly become the official setting. The `onboarding` skill in the Claude for Manufacturing plugin guards against this with the rule "Mined is not confirmed." Claude is told to show any value read from a file with the label *inferred, from <file>*, and never to place it in a table of findings as if it were settled. The value stays inferred until the user says yes to it in its own setup step, where the question becomes *confirm or correct* and names the file. One setting is not taken from the calendar even in that form: the production-day boundary, the point at which the plant's production day begins, is still asked directly in Step 4, whatever a shift calendar says.